Hundreds of unrelated documents that together exceed one context window can be processed piece by piece, provided the pieces are genuinely independent. A frontier Claude model can plan the job, hand the bulk work out, and then synthesize what comes back, keeping control of the loop throughout. What that frontier model costs depends on the difficulty of coordinating the parts. The Claude Platform name for this two-model design is the orchestrator strategy.